**Once CMEK is on, is everything under our key? And do features that can't use our key get disabled?**

No on both counts. With customer-managed encryption keys (CMEK) on Claude Platform, some data remains encrypted with Anthropic's key. Examples are audit logs, user profile fields, OpenTelemetry destination settings and account data for your users. The features that store this data remain available, but what they store isn't encrypted with your key.

You can turn off some of these features in **Settings**, though not all of them. Claude Console feedback, for instance, has no setting that turns it off.